**Combining system prompt flags in Claude Code**

`--append-system-prompt` and `--append-system-prompt-file` can be passed alongside `--system-prompt` or `--system-prompt-file` in Claude Code. The combination replaces the default system prompt and still appends your extra text.

```bash
claude --system-prompt-file ./prompts/review.txt --append-system-prompt "Always use TypeScript"
```

A second kind of pairing has a version requirement. From Claude Code v2.1.283, a flag can be passed with its own file form, such as `--append-system-prompt` with `--append-system-prompt-file`, and both are used.